**As I understand it, every Compliance API call is authorized by picking the right key type. Any gotchas I'm missing?**

There are two, and the second one breaks your premise.

First, timing matters for Safety Cases. A Console Admin API key (`sk-ant-admin01-...`) covers the Activity Feed and Safety Cases, but it works for Safety Cases only if you created it while the Safety Cases API was available. The key type alone doesn't settle the question, so check when yours was made.

Second, reading a flagged message doesn't use a key at all. That operation takes an access token. Neither a Console Admin API key nor a Compliance Access Key (`sk-ant-api01-...`) is the credential for it, so plan for an access token in that part of your integration.